**`myIpAddress()` inside the sandbox**

`myIpAddress()` returns the sandbox's internal address, not the device's, when a PAC (proxy auto-configuration) script is evaluated inside the Claude Desktop on 3P sandbox. This holds for the OS's PAC script and for one pinned from managed configuration. A script that chooses a proxy by client subnet can therefore give the sandboxed shell, where task commands execute on macOS and Windows with their own copy of the script, a different answer than it gives the device.